**Installed a channel plugin. Is it on now?**

*I ran the install for a Claude Code channel plugin. Anything else to do?*

Yes, there's a second step. A channel, meaning an MCP server that pushes outside events into your session, is installed with `/plugin install` and then enabled per session with a flag:

```bash
claude --channels plugin:<name>@<marketplace>
```

Substitute the plugin's name and the marketplace it came from, and pass the flag for each session where you want the channel active.

If the plugin comes from someone's own marketplace, it isn't on the default approved allowlist (the channel plugins in `claude-plugins-official`) and needs `--dangerously-load-development-channels` to run. An admin can include it in the organization's `allowedChannelPlugins` list. Channels are in research preview, and Team and Enterprise organizations need to enable them explicitly.